A reviewer, Ilse, compares her terminal with the screenshot a colleague pasted into a pull request for a Claude Code mod (a plugin whose hooks run on Claude Code events). The millisecond figures don't match, and she wonders whether something is broken.

Both came from `claude plugin test`, which runs a mod's automated tests from the mod's directory. Its timings vary from run to run, so the mismatch is expected. The output looks like this:

```text
tests/first-mod.test.ts:
(pass) /tally reports the tool calls the mod has seen [22.87ms]

 1 pass
 0 fail
Ran 1 test across 1 file. [0.19s]
```

Each test is listed by name along with whether it passed. The pass and fail counts follow, then a line such as `Ran 1 test across 1 file.` Those are the parts for Ilse to compare. Mods need Claude Code v2.1.287 or later.